Searching the codebase of a ski-rental booking assistant, a developer finds no place to switch on server-side request records from Claude. He wants the Claude API itself to send traces to the company's monitoring platform.

That is OpenTelemetry API tracing, and it starts with a destination. There are two ways to add one: in the Claude Console, or with the Admin API. Either route requires the Admin permission, so a developer without it needs an admin to do the step.

The hosting platform matters as well. API tracing is supported on three platforms: the Claude API, Claude Platform on AWS, and Claude Models on Google Cloud (Anthropic managed). The setup that lives in code, installing the Anthropic SDK and registering a tracer provider, belongs to SDK tracing, which is the other kind.